A DevOps engineer is packaging a colleague's video bot for deployment and has a folder of shared libraries with no notes. She wants to know which files belong there and what each one is.

The project layout in the Zoom plugin's `video-sdk/linux` skill (Anthropic's knowledge-work-plugins repository) puts the Zoom Video SDK for Linux and its Qt5 libraries in `lib/zoom_video_sdk/`:

```
lib/zoom_video_sdk/
├── libvideosdk.so
├── libcml.so
├── libmpg123.so
├── cpthost
├── libQt5Core.so.5
├── libQt5Gui.so.5
├── libQt5Network.so.5
├── libQt5Qml.so.5
└── libQt5Quick.so.5
```

`libvideosdk.so` is the main SDK and comes from the SDK tarball. `libcml.so` is marked as required. `libmpg123.so` is the audio codec, and `cpthost` is the host binary. The last five files are the Qt5 dependencies, Core, Gui, Network, Qml and Quick, which come from the SDK samples' `qt_libs` folder. She can check her folder against these nine names.